**Reloading chats from our database gives `messages_changed`. The text looks the same to me.**

*We store simplified turns, then rebuild the assistant messages and tool results before each call.*

The rebuild is the likely cause. In cache diagnostics on the Claude API, `messages_changed` means that the model, system prompt and tools all match the previous request, but an earlier entry in `messages` was altered, reordered or removed instead of appended to. Typical causes are truncated or edited history, and assistant turns or `tool_result` blocks that are re-serialized differently on resend.

Treat the history as append-only, and echo assistant `content` and tool results back verbatim. In the Python SDK:

```python
messages.append({"role": "assistant", "content": response.content})
```